# Prompt Review: A Competitor Audit Request for Claude Cowork

A designer submitted this draft for auditing competitor screenshots stored in a Claude Cowork working folder, the local folder Claude has been given access to:

```
Look at these competitor screens and tell me what you think.
```

**Comment 1: no rubric.** Without named criteria the answer is a set of impressions. Naming the heuristics gives scores that can be compared.

**Comment 2: no baseline.** Nothing here asks how the competitors relate to our current product, and every finding should be measured against it.

**Comment 3: no recommendation.** The draft invites a report. Asking which patterns to steal and which to avoid produces a decision.

The suggested replacement resolves all three comments:

```
Run a heuristic audit of these competitors. Score each screen against Nielsen's ten heuristics plus our three custom ones, note where each competitor is stronger or weaker than us, and end with the three patterns worth stealing and the three to avoid.
```

The files in the folder are the evidence for this prompt, so each score refers to a frame there.

**Comment 4: two additions improve the draft.** Append "flag anything you're not confident about" so the reviewer knows what to check first. Also put an example you like into the folder, and Claude will match its structure and voice.

**Author's question: does this need the Design plugin?** It does not. The plugin accelerates critique, design system management, UX writing, accessibility audits, research synthesis and dev handoff. If your admin manages plugins and hasn't made it available yet, the prompt still works.